An independent bookkeeper, Sam, has the same three items on his list each month: send a newsletter, follow up on leads, ask for referrals. He plans to hand those exact chores to an AI and stop there.

Claude Duet, a proactive agent, can take on more if Sam looks at the list as a whole and asks what the underlying goal is. All three items are about finding new clients. Other tasks could reach that goal differently, and Sam likely picked these three because he had the time and skills to complete them. AI has different strengths, so he can ask for different kinds of work. He starts from his true goal, finding new clients, and lets Claude Duet figure out the best way to reach it using its strengths.